Copying last year's setup looks like the quickest route for a language-school developer. The school's essay-feedback tool already has its Claude data under an RSA key in Azure, and a second product, a vocabulary quiz generator, now needs a new key of its own.

The new key shouldn't copy the old type. For every new customer-managed encryption key (CMEK) in Azure Key Vault, Anthropic strongly recommends 256-bit AES, although RSA remains supported. AES requires a Premium vault and is selected in `az keyvault key create` with these options:

```bash
--kty oct-HSM --size 256
```

The essay tool's key stays RSA. Moving an existing key to AES isn't currently supported, so no AES version should be added to an RSA key already used for CMEK. Give the quiz generator's key an unused name, since reusing a name adds a new version to the existing key.